Empty strings stand where the explanatory text would go in the tool that the Claude Cookbook "Tool evaluation" notebook (September 10, 2025) puts under test. The definition says nothing about what the tool does and nothing about what its `expression` input should contain, and the Python comments call both descriptions unhelpful. The tool in question is `calculator`, defined in the dictionary `calculator_tool`.

```python
calculator_tool = {
    "name": "calculator",
    "description": "",  # An unhelpful tool description.
    "input_schema": {
        "type": "object",
        "properties": {
            "expression": {"type": "string", "description": ""}  # An unhelpful schema description.
        },
        "required": ["expression"],
    },
}
```